The ID is correct, the project hasn't been deleted, and it belongs to the company. Still, a developer at a warehouse robotics firm gets `404` each time her script asks for the cost labels on one claude.ai project, while its neighbors respond normally.

She is calling the Admin API project tag endpoints, a beta for eligible Claude Enterprise organizations. They read and set project tags, labels such as `team` set to `research`. For a project that exists in the caller's own organization, two documented reasons explain a `404`. The project may be protected with trusted devices, or claude.ai may have created it for a feature of its own.

These aren't the only possible causes, since other projects can return `404` as well. Being archived isn't one of them, and neither is being private: an Admin API key reads and sets tags on private projects too.